`case_closed` is a value of `error.details.error_code` that the Claude API returns with a 400 status from the beta Respond to Review Case endpoint, `POST /v1/compliance/review/cases/{case_id}/respond`. It appears when the compliance review case, a record of messages that Anthropic flagged for an organization to review, is already closed and either has a response different from the one being sent or has no response at all. A request matching the closed case's existing response gets a 200 instead.